While registering a client for the company's new Claude app, an identity engineer named Tomás notices that each sign-in asks for a scope he never configured: `offline_access`. He wonders whether to allow it.

The request comes from Claude Desktop on 3P during in-app Workforce Identity sign-in to Google Cloud's Agent Platform (formerly Vertex AI), where users authenticate with a corporate identity provider (IdP). The app asks for `offline_access` so that the IdP returns a refresh token, and that refresh token lets the app renew the sign-in silently.

Tomás should let the client receive the scope if he wants employees to avoid repeated prompts. The request can be dropped by setting the `omitOfflineAccess` field of `inferenceVertexWorkforceOidc` to `true`, which is meant for IdPs that reject the scope. Users then sign in again whenever the ID token expires, typically about once an hour.